A communications lead at an animal shelter runs the newsletter, the website and the donor emails with four colleagues, and hiring more is off the table. She wants to hear from a peer with a similarly thin staff. In Anthropic's case study, Jay Martin, Marketing and Communications Manager at Montgomery County Food Bank in Texas, said: "If you want your team of five to feel like a team of 15, use Claude. It allows more focused and precise work." His own practice gives the context. He uses Claude in Chrome daily for form building and website editing. He once left a Claude Cowork session running for an evening and returned to a finished donor workflow, which he estimated would have taken about a day to build by hand.